**Q: Skeptical here. Doesn't a two-model team look cheaper only because it's compared with an agent doing a different amount of checking?**

The Claude Cookbook orchestrator-pattern notebook for Claude Managed Agents (published July 2, 2026) controls for that. It runs the team, a frontier orchestrator plus cheap search workers, against a single frontier agent with the same tools, held to the same verification standard, on the same question, and it compares real bills and wall-clock time. On the authors' runs, both arms read about the same amount, and 84-98% of the team's input tokens were billed at the worker rate. One caveat applies to those figures: the runs were made before the notebook moved to the `multiagent_20261001` type of `multiagent` block.